**Checking everything, or checking nothing**

Two colleagues at a small museum disagree. One rereads every line of AI output with equal suspicion, even a casual rewording of a label. The other accepts whatever comes back, including draft text for the catalogue. Both apply a single level of trust to every job.

Claude Academy's AI Capabilities and Limitations course calls the alternative calibrated trust, and it has two steps. First, locate the task on the continuum, or range, of each of the four AI properties that the course describes. Second, match verification habits and context habits to where the task sits. Under this approach the colleagues would place the label rewording and the catalogue draft separately, then decide for each one how much to check and what context to supply.